# Memo to a product manager: what each feature request needs from Claude Managed Agents

You sent four requests for the tutoring product. Here is how each maps to delegation in Claude Managed Agents (beta), using the `multiagent_20261001` type.

**1. The homework solver.** It takes one question, works it out and replies, with no fan-out. Simple agents, single-step agents and one-question-at-a-time agents of this kind need neither a roster nor dynamic workflows. One exception could arise later: if the solver delegates a question's reading to copies of itself, it fits a roster with `workflows: {"type": "disabled"}`.

**2. The lesson-building team.** You asked for a team with an exercise writer and a diagram specialist. That is roster work, because a roster passes well-scoped tasks to cheaper workers or to specialists with their own system prompts and tools. Each one works in a separate session thread that we can list and stream. A requested team of helpers or specialists also gets workflows enabled.

**3. A second opinion for the lesson builder.** An agent with a roster can have an advisor too, meaning a model it consults mid-turn. We add `advisor: {"type": "enabled", "model": ...}` to the same `multiagent` block that holds `workflows` and `subagents`. On this type it must never go into `subagents.predefined_agents` as a `{"type": "advisor"}` entry.

**4. Checking all 120 lessons against the new syllabus.** A session can hold 25 child threads at a time, so a roster would have to take 120 lessons in batches. A task with more pieces than that always calls for a workflow run, in which the server carries out a multi-phase program that the agent wrote. All agents in a run use tokens, so these sessions get a budget.

If we deploy on Amazon Bedrock, only the `coordinator` type is accepted, with no workflow runs and no advisor models.